Server names passed to the MCP connector are rejected by Claude Sonnet 5.6 in three cases: the name is empty, it is too long, or it contains an unsupported character. The colon in `localhost:8080` is one such character. Each rejection is a 400 error that states the limits. A short name such as `example-mcp`, made of ASCII letters, digits, hyphens and underscores, can stay as it is. For other names, send Claude Sonnet 5.6 a request listing those servers and check the result.